Proctoring and identity verification are part of every Claude certification exam, and Anthropic says they matter because the credentials are used to make decisions. It names two. The number of certified practitioners a firm has determines its standing in the Claude Partner Network, and those counts are relevant when companies vet who will work on their systems. Proctoring means the exam is taken under supervision.